**Q: New to the Datadog API. What base URL and headers does a request need?**

The endpoint reference in the `datadog-api` skill, part of the datadog plugin in Anthropic's claude-tag-plugins repository, sends every request to a base URL held in `${DD_API}`. For organizations on Datadog's US1 site, that is `https://api.datadoghq.com`. The headers are these:

```
DD-API-KEY: ${DD_API_KEY}
DD-APPLICATION-KEY: ${DD_APP_KEY}
Content-Type: application/json
```

`DD-APPLICATION-KEY` is required for nearly all endpoints, and `Content-Type: application/json` belongs on any request that has a body. If your organization is not on US1, substitute its own site: `us3.`, `us5.`, `datadoghq.eu`, `ap1.`, `ap2.` or `ddog-gov.com`.